Inheritance between Java schema classes produces flat JSON in Claude structured outputs. When the Claude Java SDK derives a JSON schema from a class `Derived` that extends `Base`, the inherited property and the subclass's own property sit side by side in one object, with no nesting.

```java
static class Base {
    public String a;
}

static class Derived extends Base {
    public String b;
}
```

A response for `Derived` looks like this:

```json
{
  "a": "hello",
  "b": "world"
}
```